On the jump box for a city parking-enquiry bot there is `jq` and little else. The developer holds a long dotted string from SPIRE and wants to see what it claims before connecting the bot to the Claude API through Workload Identity Federation.

That string is a JWT-SVID, an ordinary signed JSON Web Token, and one `jq` filter prints its claims:

```bash
spire-agent api fetch jwt \
  -audience https://api.anthropic.com \
  -socketPath /run/spire/sockets/agent.sock \
  -output json \
 | jq -r '.[0].svids[0].svid' \
 | jq -rR 'split(".")[1] | gsub("-";"+") | gsub("_";"/") | @base64d | fromjson'
```

The first `jq` extracts the bare token. In the second, `split(".")[1]` selects the payload segment, the two `gsub` calls turn `-` into `+` and `_` into `/`, `@base64d` decodes the result, and `fromjson` parses it. Compare `iss` with the registered OIDC Discovery Provider URL and `sub` with the workload's SPIFFE ID, and look for `https://api.anthropic.com` in `aud`.